Tool usage metrics are the part of the Claude Code Analytics API that deals with acceptance and rejection. For the Claude Code tools Edit, MultiEdit, Write and NotebookEdit, they let an organization monitor the rates at which tool actions are accepted or rejected, broken down by tool type. As with the API's other data, they are aggregated per day and retrieved with Admin API credentials.